**I wrote one generic pager around `next_page` for the whole Claude API, and it stops after the first page on the Models API. Every list endpoint paginates the same way, doesn't it?**

They don't. The Message Batches API, the Models API, and several Admin API endpoints use a different cursor scheme from `page` and `next_page`:

| | Many list endpoints | Message Batches, Models, several Admin endpoints |
| --- | --- | --- |
| Query parameters | `page` | `after_id`, `before_id` |
| Response fields | `next_page` | `has_more`, `first_id`, `last_id` |

Your pager is looking for a field that `GET /v1/models` doesn't return. Give it a second code path for the ID-based scheme, and check each endpoint's reference page for its exact pagination fields.